**Retrospective: the afternoon we looked under the wrong heading**

**Goal.** We wanted to give Claude reference material about the Claude API while it helped us write an integration.

**What we did first.** One of us opened the "Additional resources" page of Claude Platform, read the first group of links and stopped there. That group, "Learning resources", contains the Quickstarts, Courses, Claude Cookbook, Use case guides and Glossary. We spent a few hours hand-assembling a summary from those.

**What we missed.** The page has a second group, "Resources for AI ingestion". Ingestion here means that a model reads the material as input. The group has two entries:

- The **API primer for Claude ingestion**, at https://platform.claude.com/docs/en/claude_api_primer. It is a concise API guide, and Claude is its intended reader.
- **llms.txt**, at https://platform.claude.com/llms.txt. It is an index of the documentation, optimized for large language models (LLMs).

**A second slip.** After finding both, a teammate treated them as interchangeable. They serve different purposes: the primer is a short guide to the API, and llms.txt is an index. The same teammate also guessed at an address under `/docs/en/` for llms.txt, although the file is published at the root of platform.claude.com.

**Changes.**

1. Our hand-written summary is retired, and the API primer takes its place as the guide we supply to Claude.
2. The llms.txt address goes into our team notes as the LLM-optimized documentation index.
3. The five learning resources stay on the list for our own study.